**Returning one MCP tool result for both the model and an application (TypeScript)**

A tool on a Model Context Protocol (MCP) server can have two kinds of readers: a language model that wants text, and an application that wants JSON it can work with. The TypeScript weather server example serves both from a single return value. Readable text is placed in `content`, while the identical data, shaped to fit the tool's output schema, is placed in `structuredContent`. Its `get_alerts` handler shows the pattern, with `text` as the formatted alerts and `alerts` as the array behind them:

```typescript
return {
  content: [{ type: "text", text }],
  structuredContent: { alerts },
};
```